**Q: I verified our connector's sign-up with my Claude Enterprise account on the test page, so Enterprise customers are covered, right?**

No, that result doesn't carry over. People in a Claude Enterprise organization aren't shown the **Continue with Claude** dialog box when they add your connector. The connector's test page on claude.ai is an exception and can display the dialog box for Enterprise accounts too, which explains what you saw.

If you can, test with a Free, Pro, Max, or Ultra account: on a Team or Enterprise plan, the test page run might be blocked or might add the connector for the whole organization. Sign-up from your connector belongs to the Sign in with Claude beta, where behavior can change.